A custom OpenTelemetry collector endpoint forwards Claude for M365 activity to an organization's existing observability stack. Spans exported to it skip the allowlist filter that applies to Anthropic's own collector, so they include the audit trail: session identifiers, surface, tool inputs and outputs, prompt content, and document references. Treat the endpoint as holding prompt and document content when you scope access controls and retention. A collector delivered by an administrator-managed settings document is an exception, since it receives only the content categories that document selects.